An investor used to retailers is assembling figures on a subscription software company and is unsure which operating measures to collect. The datapack-builder skill, part of the investment-banking plugin in Anthropic's financial-services GitHub repository, has an industry adaptation for Technology/SaaS companies.

It captures ARR (Annual Recurring Revenue) and MRR, its monthly counterpart, along with customer count by cohort, CAC (Customer Acquisition Cost) and LTV (Lifetime Value). It also captures churn rate, both gross and net, net revenue retention, the Rule of 40 (growth % + EBITDA margin %) and the magic number, a measure of sales efficiency. Formatting follows what each figure measures: ARR is currency with $, customer count is a number with no $, and rates are percentages.